An Aptus.AI account with an active subscription is the prerequisite, and that account is left unchanged because access is read-only. A further limit concerns output: the full text of a law, regulation or ruling is never returned. These conditions apply to Aptus.AI - NextOS, the Claude marketplace plugin that gives an AI assistant the legal research of NextOS.